`ANTHROPIC_CUSTOM_HEADERS`, which lists extra headers that Claude Code sends to an organization's LLM gateway proxy, can go in the `env` block of a Claude Code settings file. JSON strings can't span multiple lines, so put `\n` between the `Name: Value` pairs:

```json
{
  "env": {
    "ANTHROPIC_CUSTOM_HEADERS": "X-Org-Route: prod\nX-Tenant: example"
  }
}
```

Routing and tenant header names like these two count as headers that need approval. When a project settings file supplies them, Claude Code applies them under its rules for when it applies `env` values.